# How to find the error behind a failed Claude Code self-hosted session

These steps are for operators of self-hosted environments, which run Claude Code cloud sessions on runners deployed in your network. The feature is in public beta on Team and Enterprise plans.

1. **Make sure you have both output streams.** Once logging is initialized, the runner sends its lifecycle log to stdout and its debug output to stderr. Pass `--log-file`, or configure your platform's log collection, so that you capture the two together. With `--log-file`, `self-hosted-runner doctor` can tail them as well.

2. **Search with text tools.** The lines are plain text, not JSON. With the log saved as `runner.log`:

   ```bash
   grep -F -e '[runner:fatal]' -e '[runner:error]' runner.log
   ```

   `[runner:fatal]` lines are part of the lifecycle log on stdout. If the runner failed on its base directory, look at stderr, where those failures print before logging is set up.

3. **For `This runner couldn’t use a folder on its machine`,** read the `[runner:error]` lines. A folder that is a link to your clone calls for naming the clone with the `--repository-folder` flag.

4. **For `No error output reached the runner`,** look for a `child debug log preserved at` line that belongs to the failed session. If there is one, it gives a path, and the file at that path is what to read.

5. **Make the next failure readable.** If your sessions go through a wrapper script or a `command` hook, leave its stderr attached. The error output then shows up the next time a session fails.